An administrator of a third-party (3P) Claude Desktop deployment who wants to stop users from making or uploading their own skills has had a single switch since version 1.25927.0 (2026-08-04). Turning it off removes the places in the app for creating and uploading skills and also disables the tools Claude uses to create them. The key is `skillCreationEnabled`, found under workspace restrictions in the Setup window. Skill creation remains allowed until the value is changed to `false`.